**`UnsupportedMCPValueError`, `ctx.logger` and the `Anthropic:` prefix**

`UnsupportedMCPValueError` is the example that the CLAUDE.md of anthropics/anthropic-sdk-typescript gives of a typed error for content the SDK can't convert. Contributors are told to throw such an error so the caller can catch it, and not to quietly turn the content into text. The same guide sets two conventions for messages: code running in middleware logs through `ctx.logger`, and a deprecation message starts with `Anthropic:`.